**Q: I assume the Elastic Cloud Serverless plugin for Claude runs on some kind of MCP server. Is that right, and if so, which one?**

That's right. The Elastic Cloud Serverless plugin in the Claude marketplace is powered by Kibana's MCP Server. The listing names what you can do through the plugin, including ES|QL queries, index exploration, log investigation, case management, visualizations and workflow orchestration, and says these are "all powered by Kibana's MCP Server." So when Claude is connected to an Elastic Cloud Serverless project through this plugin, Kibana's MCP Server is the component behind those capabilities.